The `performance-insights` skill for the merchant agent in Anthropic's anthropics/commerce-agents repository treats the latest date in a returned series as the latest date the data covers. A period extending past that date is partial. The skill gives two ways to handle it: compare the partial period with the matching part of the baseline, or say that the comparison is partial against complete and give both end dates.